**Storing plan-mode files inside your project**

Out of the box, the plan files that Claude Code writes during plan mode land in `~/.claude/plans`, because no location is configured. To keep them in a folder within the project, give Claude Code a string path; it is interpreted from the project root, so `./plans` means a `plans` folder at the top of the project, and a path leading outside that root is not honored. The setting that takes this path is `plansDirectory`, and user, project, local and managed settings files all accept it.

```json
{ "plansDirectory": "./plans" }
```